**Claude Academy on where human-agent practices come from**

Claude Academy's course "Building effective human-agent teams" closes its getting-started lesson with an observation about its own advice: most of the practices were healthy team habits long before agents. What agents change is the price of neglect, because they make those habits costlier to skip. The practices in question include working in the open, giving each recurring job one owner and holding a weekly retro.